The `install` command places Claude Desktop's remote server and Claude Code on a Linux host when they are preinstalled for SSH remote sessions. Copy the verified `server` and `claude` files to a folder on the host that only root can write. As root in that folder, set `HELPER` to the SSH helper (remote server) version and `CODE` to the Claude Code version, then run:

```bash
P=/usr/libexec/claude-desktop-ssh
install -d -m 0755 -o root -g root "$P" "$P/srv" "$P/srv/${HELPER:?}" "$P/ccd-cli"
install -m 0755 -o root -g root server "$P/srv/${HELPER:?}/server"
install -m 0755 -o root -g root claude "$P/ccd-cli/${CODE:?}"
```

If the host has an application allowlist, add both installed files to it.